Getting from a recipe to a shopping list on the phone does not require retyping ingredients. A user can say, "Create a shopping list with all the ingredients I need, organized by store section, and add the items to my grocery list in my Reminders app," then ask for a reminder to visit the store. The items are saved into a list that already exists in Reminders. This works through Claude for iOS, which handles to-do items the same way.